A finished pitch deck should not still carry the template's instruction boxes as they were; those boxes tell the author what to do and are meant to be reformatted or removed, whereas output areas receive the actual content. Instruction boxes are colored, often yellow with white text. Templates also often guide the author through [bracketed] placeholder text marking what to replace and through example content that shows the expected format. Telling these apart is the third template-analysis step in the Content Mapping Reference, part of the pitch-deck skill in Anthropic's Pitch Agent plugin (anthropics/financial-services).